**I wrote a test asserting one progress update per tool call with `claude-opus-5-5`, and it fails intermittently. Bug on the API side?**

The assertion is too strict. Claude Opus 5.5 is not guaranteed to write a progress update, the short note that introduces a tool call, before every call. It can skip the note, or it can put a brief remark in a text block. Your app should cope with both outcomes: a call with no update, and a remark that arrives as text.

You can ask for a note before each call through the system prompt:

```python
system="Before each tool call, say what you found and what comes next."
```

Keep `thinking.display` at `"updates"` and send the `thinking-display-updates-2026-08-18` beta on the Messages API. Even with that prompt, handle both fallback cases.